# Forum answer: "My fast mode call returned 200 but feels no quicker"

> I send `speed: "fast"` and the `fast-mode-2026-02-01` beta header to Claude Opus 4.6 on the Claude API. Nothing fails, and nothing speeds up. Why?

A successful response isn't proof of fast speed. Claude Opus 4.6 doesn't support fast mode, and when that beta header is attached the Claude API serves the request at standard speed without raising an error. The response says so: `usage.speed` is `"standard"`. If you sent the identical request to Claude Models on Google Cloud (Anthropic managed), you would get a `400` error, with or without the header.

Switch to a model that has fast mode, such as Claude Opus 5.5, and read the field with the Python SDK:

```python
import anthropic

client = anthropic.Anthropic()

response = client.messages.create(
    model="claude-opus-5-5",
    max_tokens=1024,
    speed="fast",
    messages=[{"role": "user", "content": "Hello"}],
)

print(response.usage.speed)  # "fast" or "standard"
```

The printed value is the speed at which the request really ran, which is more dependable than timing it by feel. Fast mode improves output tokens per second, not time to first token.

Your case is the odd one among the results a `speed: "fast"` request can have:

| Situation | Result |
| --- | --- |
| Supported model, runs fast | `usage.speed` is `"fast"` |
| Model without fast mode | Error |
| Claude Opus 4.6 plus the beta header | Success at standard speed, or `400` on Claude Models on Google Cloud (Anthropic managed) |
| Fast mode rate limits, ramp limits, or capacity exceeded | `429` or `529` |